**Question:** Fresh data is always better, so I plan to set `use_cache` to `false` on every Claude web fetch request. Any reason not to?

**Answer:** Yes, `false` is meant for two situations only: the user explicitly requests fresh content, or the source being fetched changes rapidly. It should not be a blanket default.

`use_cache` is an optional boolean on the web fetch tool in the beta Messages API, accepted by the `web_fetch_20260309` and `web_fetch_20260318` versions. It controls whether cached content is used. With `false`, the tool bypasses the cache and fetches fresh content.

```json
{
  "type": "web_fetch_20260318",
  "name": "web_fetch",
  "use_cache": false
}
```

A definition like this one suits a request where the user says "get the latest version of this page."